Oksana runs training for an accounting firm and must decide whether the next workshop should cover Claude in spreadsheets, email, slides or documents. So far she has only hallway impressions.

The Claude API's beta List User Activity endpoint, `GET /v1/organizations/analytics/users`, gives her the split. It is available to organizations on a Claude Enterprise plan and needs an API key with the `read:analytics` scope. Each row contains `office_metrics`, which reports Office Agent activity broken out by Office product in four fields: `excel`, `outlook`, `powerpoint` and `word`. Oksana can compare the four objects across staff to see which product gets the least use.

To find the heaviest Excel users, who might help teach, she sorts by that product's message count:

```bash
curl -G https://api.anthropic.com/v1/organizations/analytics/users \
    -d starting_date=2026-09-01 \
    -d order_by=office_metrics.excel.message_count \
    -H "Authorization: Bearer $ANTHROPIC_API_KEY"
```